A person planning a churn report can ask Claude which certified datasets to use and what usage restrictions apply. A question about terminology works as well, such as what "active subscriber" means in the business glossary and which datasets implement that term. These two requests illustrate getting safe-usage guidance and looking up glossary terms, and they come from the Claude marketplace listing for the Informatica plugin, which serves Informatica Intelligent Data Management Cloud.